**Q: Isn't the Claude Files API still in beta and limited to Anthropic's direct API? We run through a cloud provider.**

Neither limit applies. The Claude Files API, which lets you upload a file once and reference it by `file_id` in later requests, has stable status. It is stable on four platforms:

- Claude API
- Claude Platform on AWS
- Claude Models on Google Cloud (Anthropic managed)
- Microsoft Foundry (hosted on Anthropic)

Check your setup against those full names, since the qualifiers are part of them. The Google Cloud entry is the Anthropic managed offering, and the Microsoft Foundry entry is the one hosted on Anthropic. If your deployment is one of the four, the Files API is available to you as a stable feature.